**The closing question of Anthropic's life sciences guide**

In the Enterprise AI Transformation Guide for Life Sciences, Anthropic treats AI's effect on the industry as settled and puts a different question to readers. The guide states: "The question isn't whether AI will reshape life sciences. It's whether your organization will lead that change or follow competitors who moved first." The two sentences come in the guide's closing vision, just before its invitation to begin an AI transformation.